**Q: My Claude Code plugin ships files in `bin/`. I assume that still makes `claude plugin validate --strict` fail?**

It doesn't anymore. Claude Code 2.1.346 changed `claude plugin validate` to report files in a plugin's `bin/` folder as a note instead of a warning, and as a result `--strict` no longer fails on them. You will still see them mentioned, only at the note level.

Plugin removal got a change in the same release. `claude plugin uninstall` and `/plugin` now show a warning when a plugin's saved options or secrets may not have been deleted, and the warning says what to do next.